SEP-2596, created on 2026-04-17, gives individual features of the Model Context Protocol (MCP) specification a lifecycle of their own, separate from the revision lifecycle of the specification document. It introduces three feature states: Active, Deprecated and Removed. It also sets the criteria and procedure for moving a feature between states, a minimum window between deprecation and removal, and the documentation that each transition requires. The stated goal is a predictable timeline that SDK authors and implementers can plan migrations against.